The founder of a real-estate listing generator needs to invite three contractors to his Claude Console organization. He holds the admin role and wants a temporary credential at his terminal.

An access token with the `org:admin` scope fits: it is short-lived and manages the whole organization. The `ant` CLI commands that obtain it change environment variables, so he opens a shell reserved for administration and runs:

```bash
ant profile list
unset ANTHROPIC_API_KEY
ant auth login --profile admin --admin
export ANTHROPIC_AUTH_TOKEN=$(ant auth print-credentials \
  --profile admin --access-token)
```

The first command lists profiles, with an asterisk beside the active one, which he writes down so he can switch back later. The second clears the API key variable. The third signs in under a separate `admin` profile, and the last exports the token.